**Q: I've always called the Claude Admin API with an `sk-ant-admin` key. For workspace management on Claude Platform on AWS, do I keep that key or switch to an `org:admin` OAuth token?**

Neither credential works there. On Claude Platform on AWS, organization-management requests travel through Amazon's gateway, and you sign them with your own AWS credentials. Admin API keys (the `sk-ant-admin...` kind) and OAuth tokens are both the wrong tool on that platform. The same signing applies to each endpoint group that is available: workspaces, CMEK (customer-managed encryption key) external keys, telemetry destinations, and usage and cost analytics. For the beta analytics calls, the IAM actions `ListAccountUsage` and `ListAccountCost` provide the authorization.